**Any way to check whether prompt caching is working in my Claude Code session?**

Run `/usage` on Claude Code v2.1.251 or later. Once the main conversation has received its first API response, the Session block includes a `Prompt cache (main)` line:

```text
Prompt cache (main):   14 requests · 91% of input tokens from cache · 2 misses (last 6m 10s ago, 310.2k tokens re-cached) · 1 expected rebuild (compaction or tool-result clearing) · warm (1h TTL, last activity 40s ago)
```

It reports how many requests were made, what share of input tokens came from cache, the cache misses, and whether the cache is currently warm. Only the main conversation is counted, so subagents are left out. Running `/clear` resets the line along with everything else in the Session block.